Ravi, a bookkeeper, is chatting aloud with Claude while sorting receipts. His questions have turned from quick lookups to a tricky depreciation puzzle, and he assumes he must hang up and start over to get a different model.

He can stay where he is. In Claude's voice mode, the spoken two-way conversation feature in the Claude apps, he taps or clicks the model selector and switches models in the middle of the conversation. The selector offers a model such as Sonnet, Opus, or Haiku without asking him to pick a specific generation, and the models on offer follow his plan. One model is missing from that list: Claude Fable is not currently available in voice mode, so Ravi has to choose among the others while he is speaking.